**Worked Example: Investigating a Failed Test with the BrowserStack Plugin for Claude**

Suppose a developer's automated checkout test has started failing. The BrowserStack plugin for Claude is described in its marketplace listing as covering this situation: besides managing test cases and running manual or automated tests, it lets users debug failures and get suggested fixes. The listing says this work is done through plain English prompts.

The developer might proceed as follows.

1. Identify the build. The plugin includes getBuildId and listBuildId, two tools concerned with build identifiers.
2. Ask for the evidence, with a prompt such as "Pull the failure logs for the checkout test." Pulling failure logs is one of the actions the listing names, and the plugin has a tool called getFailureLogs. It also offers fetchAutomationScreenshots and fetchBuildInsights.
3. Ask why it failed. The listing advertises AI root cause analysis, an AI-produced explanation of a failure's underlying cause, and the tool list contains fetchRCA. Another debugging tool is fetchSelfHealedSelectors.
4. Request a suggested fix.
5. Check the behavior again. The listing says prompts can launch sessions on real browsers and devices, create new test cases and runs, and run accessibility and visual checks.

One further tool on the listing, help-asset-upload, sits outside this build-and-debugging set.